Organization settings > Claude Ship, at claude.ai/admin-settings/claude-ship, is the page that holds the settings for Claude Ship, the GitHub pull request agents Code Review, PR Steward, and Claude Approvals on Team and Enterprise plans. Using it requires an Owner role or the Claude Ship Admin permission, which an Owner can grant on the Enterprise plan. Code Review's settings moved to this page, so organizations that already use Code Review find them there.